Adspirer Social Ads, the Claude marketplace agent for Meta Ads and TikTok Ads, is built for agencies as well as in-house teams. It lets users manage multiple brands and client ad accounts from one place. They can switch between accounts within the conversation, and they can run PPC and paid media reporting that spans all of their accounts.